Whether Claude Code allows channels, through which plugins push messages into sessions, depends by default on the account. Pro, Max and Ultra plans have them allowed, as do Anthropic Console accounts without managed settings. On claude.ai Team and Enterprise plans, and on Console accounts with managed settings, they start out blocked. An organization lifts that block by setting the managed-only Boolean `channelsEnabled` to `true` in `managed-settings.json`. Writing `false` behaves exactly like omitting the key, so the account-based defaults still apply.